**The `tool_use` content block in the Claude Messages API**

A `tool_use` block represents a call to a client tool, one that runs in the developer's code. A response with client tool calls has one or more of these blocks and a `stop_reason` of `tool_use`. Each block includes `id`, a unique identifier for that particular block; `name`, the tool being used; and `input`, an object containing the input passed to the tool.

```json
{
  "role": "assistant",
  "content": [
    {
      "type": "tool_use",
      "id": "toolu_01A09q90qw90lq917835lq9",
      "name": "get_weather",
      "input": { "location": "San Francisco, CA" }
    }
  ]
}
```